**Question:** Is the Claude Code native download still around 340 MB on Linux? And is memory use any better these days?

**Answer:** The 340 MB figure is out of date. Claude Code 2.1.243 made the binary for native installs and auto-updates zstd-compressed, which brought the download to about 75 MB instead of 340 MB on Linux x64.

Memory use improved in the same release. Native builds now load code on demand instead of keeping the whole bundle resident, and that change saves roughly 40–70 MB of memory per session. Both improvements concern native builds of Claude Code.